**How to start, resume and make one change with the single-agent-loop skill**

These are the working instructions that the single-agent-loop skill, from Anthropic's repository anthropics/single-agent-loop-kit, gives Claude while it moves a multi-agent system toward one agent loop.

**Find the starting point.** Look for `single-loop/PLAN.md` in the repo. When the file is absent, begin at step 0, the audit. When it exists, read it and pick up at the first unticked box in its status list, then at the first unticked item in its worklist.

**Put the starting state in git.** A folder that is not yet a git repository needs `git init` and a commit of the starting state before any change, and this requires the person's okay. Include `single-loop/` in that commit so that the plan travels with the code. If the repo ignores that folder, report it at the first check-in. Eval results and traces stay out of git unless the team wants them shared.

**Carry out each change in the plan.**

1. Make that single change on its own branch or commit.
2. Run the eval as the next variant. Variant numbers follow the order in which changes are made, not their position in the worklist, so the first change made is `v1` even if it sits further down the list.
3. Run `scripts/compare.py` against the last variant that was kept.
4. Check in with the comparison and a recommendation: keep, fix or revert, or rerun when the result is unclear. The person makes that call.
5. Tick the item in `single-loop/PLAN.md` and fill in its section under "Changes" with the numbers and the decision.